**Empty `outcome_evaluation_start_id` after cancelling. Bug?**

Interrupted a Claude Managed Agents session seconds after defining an outcome. Got an end event, never saw a start event, and my lookup on that ID crashed.

**Answer:** That is expected behavior in the Managed Agents beta. A `user.interrupt` event pauses work on the active outcome (the rubric-graded goal you defined) and produces a `span.outcome_evaluation_end` event whose `result` is `interrupted`. The event is emitted even when the grader hadn't begun evaluating. If no `outcome_evaluation_start` fired before your interrupt, there is no start event to point to, so `outcome_evaluation_start_id` is an empty string. Have your code handle that value. After the `interrupted` result, you can start a new outcome on the session.